The cause is found: a disk permission on the server kept a community theater's rehearsal-scheduling agent from loading its saved notes. The session is still sitting there, though, and the developer is unsure how to get it moving again.

This is a Claude Managed Agents (beta) self-hosted session whose memory store, the persistent notes that the SDK worker mounts under `/mnt/memory`, failed to mount. The signature is a session that goes `idle` with the `requires_action` stop reason shortly after a worker claims the work, with no error event.

Recovery takes two steps, in this order. First, repair the worker host according to the worker's log line, for example by making `/mnt/memory` writable. Second, send `user.interrupt` to the session. The work is re-queued, and the next claim retries the mount, which is why the host has to be fixed beforehand.